**Q: Am I right that Wordsmith's own developers use Claude too, beyond the legal product they sell?**

Yes. Alongside building Claude into its product for in-house legal teams, Wordsmith's engineering team adopted Claude Code extensively. Anthropic's case study says the team dropped many licenses in favor of Claude Code, which it calls Claude's development environment. According to the case study, the shift delivered a 20-30% improvement in developer velocity and accelerated feature development across the Wordsmith platform. The same result appears as one of its headline figures: 20-30% faster feature development, using Claude Code across the development team.